Every Friday, a developer at an online furniture shop reads a sample of transcripts from the store's customer support agents, hunting for anything that went wrong. The shop now has a dozen agents on self-hosted Claude Managed Agents, and the manual reading no longer keeps up.

Risk detection, a feature of self-hosted Claude Managed Agents, covers this job. It runs checks that review the recent sessions of selected agents and reports the risks that it finds for each agent. The developer enables it in the console on the shop's own server: select **Risk detection**, click **Turn on risk detection**, and pick the agents to review. The server needs a release that includes the feature and an inference credential that can call `claude-haiku-5-5`, and the developer needs the `admin` role.